# How a HIPAA or FERPA restriction divides a Claude trace

An OpenTelemetry trace of a Messages API call can combine spans from two emitters, and the difference matters to an organization that has a HIPAA or FERPA data-handling restriction with Anthropic.

The Claude API produces the `anthropic.messages.create` server span, the `anthropic.model_request` spans beneath it, and one tool span for every use of a server tool or MCP connector tool that it runs. The Anthropic SDK, running in your application, produces each request's client span, the `anthropic.messages.tool_runner` span, and `anthropic.custom_tool_use` spans. That second group appears only after SDK tracing is set up.

Ordinarily, the content mode determines whether spans include prompts and responses. Full content includes them, and the attributes that hold them are tagged Content in the OpenTelemetry span reference. Under a HIPAA or FERPA restriction, however, a destination's mode stops having that effect. The destination exports metadata alone, even with Full content selected, and it also withholds three items:

- `user.id`
- refusal categories
- the `custom_id` of batch requests

SDK spans fall outside the restriction, so it changes nothing about what they contain.

The word "metadata" covers more than numbers in Claude tracing. In the default Metadata only mode, spans hold identifiers, timing, status, and token counts, and they also hold text of your own choosing. Examples are the names and descriptions that you give agents and tools and the names of your MCP servers.